A social studies teacher running a class debate has used plans where half the text was emphasized, and he once missed the single instruction that mattered. He wants to know how much emphasis to expect in a plan from Claude for Teachers.

The output contract of the `k12-lesson-plan-creation` skill tells Claude to highlight only the few moments a teacher must not miss. It names three kinds: a warning, such as "do not resolve the debate yet"; a collect-before-moving-on; and the one make-or-break move of a phase.

The contract gives its reason in one line: "A page where everything is emphasized highlights nothing." For this teacher, a caution about leaving the debate open is the kind of moment that gets highlighted, while routine directions are not. The visual form of the highlight is left to the path's rendering file.